**Why the MCP version stays put when the specification changes**

Tomás runs integrations for a freight broker. He wrote a script that alerts him whenever the protocol version string changes, expecting it to catch every specification update. Then he noticed revised wording in the specification while his script stayed silent.

The script is working; the Model Context Protocol (MCP) simply does not increment its version identifier for updates that maintain backwards compatibility. The identifier, a `YYYY-MM-DD` date such as `2026-07-28`, records only the last backwards incompatible change. This policy lets the protocol improve incrementally while clients and servers continue to interoperate.

Tomás can keep the script as an alarm for incompatible changes, since those are what produce a new date. To learn about compatible improvements, he has to follow the specification itself, because the revision marked Current may keep receiving them under the same version string.